`previousMessageId(null)` will not compile. The developer who wrote it maintains a Java assistant for car mechanics, sends the same repair manual on every turn, and wants to see how caching behaves from one turn to the next. Cache diagnostics in the Claude API is the right feature, and it is non-beta in the Java SDK, so `client.messages()` carries it.

The first turn has no earlier message, yet a bare `null` makes the call ambiguous. A `(String)` cast resolves it:

```java
.diagnostics(DiagnosticsParam.builder().previousMessageId((String) null).build())
```

From the second turn on, the builder takes the id of the previous message:

```java
.diagnostics(DiagnosticsParam.builder().previousMessageId(previous.id()).build())
```

The block to be cached, here the repair manual, is also marked with `CacheControlEphemeral` from `com.anthropic.models.messages`.